Will the agent lose its notes? A craft brewery's batch-planning agent keeps records about past brews under `/mnt/memory/`, and the team wants its commands to run on a machine at the brewery instead of in an Anthropic-run container.

The answer depends on the platform. Those records live in a Claude Managed Agents (beta) memory store. On the Claude API, memory stores carry over from a cloud environment to a self-hosted sandbox. The worker, the program the brewery runs to execute tool calls, downloads them to `/mnt/memory/` and keeps them synced.

Claude Platform on AWS and Claude Models on Google Cloud (Anthropic managed) are the exceptions. On those two, only sessions in a cloud environment can use memory stores, so nothing carries over. If the brewery reaches Claude through either one and needs the notes, the agent's sessions should stay in a cloud environment.